# GitHub events that start a Claude Code cloud scheduled task

A cloud scheduled task in Claude Code, formerly called a routine, is a saved prompt with one or more repositories and a set of connectors that runs automatically in the cloud. The feature is in research preview and is available on Pro, Max, Ultra, Team, and Enterprise plans. A GitHub trigger starts a new session of the task when a matching event happens on a connected repository. The Claude GitHub App must be installed on that repository.

Events come in three categories:

| Category | Fires when |
| :- | :- |
| Pull request | a PR is opened, closed, assigned, labeled, synchronized, or otherwise updated |
| Release | a release is created, published, edited, or deleted |
| Issue | an issue is opened, edited, closed, reopened, labeled, assigned, or otherwise updated |

Inside a category there are two levels of detail. A trigger can name one action, such as `pull_request.opened`, or it can respond to every action in the category.

Draft pull requests are treated differently. By default, neither opening a draft nor updating it starts a session. A team that wants the task to run when a draft is marked ready chooses **Ready for review** or **All pull request events** as the trigger's event.

After the event is chosen, filters can narrow the set of pull requests further. The task triggers only if every filter condition matches. Eight fields are available:

- **Author**: the GitHub username of the PR's author
- **Title** and **Body**: the title text and the description text
- **Base branch**: the branch the PR targets
- **Head branch**: the branch the PR comes from
- **Labels**: the labels applied to the PR
- **Is draft** and **Is merged**: the PR's draft state and whether it has been merged